**Cascading spend limits in Claude Enterprise**

Cascading is the rule that ties together the three levels of Claude Enterprise spend limits: organization, group and individual. Limits flow down from the top, which means a user can never exceed the organization-level limit. That limit, which applies to the entire Claude Enterprise org, acts as the hard ceiling for spend controls. Reaching it affects everyone, because all users lose access at that point. Spend limit settings are managed in Organization settings → Usage.